A developer building a travel-planning chat app has a Claude Managed Agents session open and wants to pass along what the traveler just typed. Her first attempt posts a bare string as the request body.

Claude Managed Agents, a beta that uses the header `anthropic-beta: managed-agents-2026-04-01`, takes input to a session as events. The SendEvents request body is an object with an `events` array. What the traveler typed goes in an event of type `user.message`, whose `content` is an array of blocks:

```json
{
  "events": [
    {
      "type": "user.message",
      "content": [
        { "type": "text", "text": "Find me a quiet hotel in Lisbon" }
      ]
    }
  ]
}
```

Even a single message is wrapped in the `events` array. In the Python and TypeScript SDKs the method is `client.beta.sessions.events.send`, and the SDK adds the beta header automatically. In Go it is `client.Beta.Sessions.Events.Send`.